A brewery's order bot is about to move to Claude with AWS billing. The developer hopes to change little: keep the code written for OpenAI-style endpoints, swap the URL, and let Claude reach a tool server that lives only on the brewery's internal network.

Neither shortcut works on Claude Platform on AWS. OpenAI-compatible API endpoints are not available there, so the calls should use the Claude API endpoints, for example the Messages API through the Python SDK's `AnthropicAWS` client.

The tool server is an MCP server, and the platform supports only MCP servers exposed over the public internet. MCP tunnels are not currently available. To be usable from Claude Platform on AWS, the brewery's server has to be exposed publicly.

Fast mode is also not available on Claude Platform on AWS, so the migration plan shouldn't depend on it.